**A Claude Code plugin changed even though auto-update is disabled**

*Q: We set `DISABLE_AUTOUPDATER` in our managed settings, so nothing should change on developer machines. One plugin still got new contents this week. Is the variable broken?*

It's probably working as designed. Check whether that plugin has a `command` source, meaning Claude Code runs a command and installs what it outputs. `DISABLE_AUTOUPDATER` switches off plugin auto-update for every marketplace, yet plugins with a `command` source fall outside it. For each such plugin that is enabled, Claude Code runs the command again in every session, and whenever the output differs from before, it installs the new output. So the assumption that the variable freezes every plugin holds only for plugins that don't use a `command` source.